**`Work.Heartbeat` and `Work.Stop` in the Anthropic Go SDK**

`client.Beta.Environments.Work.Heartbeat` sends POST /v1/environments/{environment_id}/work/{work_id}/heartbeat for an item of self-hosted work and returns a dedicated type, `*anthropic.BetaSelfHostedWorkHeartbeatResponse`. `client.Beta.Environments.Work.Stop` sends POST /v1/environments/{environment_id}/work/{work_id}/stop and returns `*anthropic.BetaSelfHostedWork`. Both beta methods of the Anthropic Go SDK take `workID`, not the environment ID, as the string argument that follows the context.

```go
client.Beta.Environments.Work.Heartbeat(ctx context.Context, workID string, params anthropic.BetaEnvironmentWorkHeartbeatParams) (*anthropic.BetaSelfHostedWorkHeartbeatResponse, error)
client.Beta.Environments.Work.Stop(ctx context.Context, workID string, params anthropic.BetaEnvironmentWorkStopParams) (*anthropic.BetaSelfHostedWork, error)
```